Side effects don't stop because a browser call failed: a download may start, or a tab may open, before the error occurs. In the Claude API's browser use tool (`browser_toolset_20260801`), both wait for the following successful result. The download event goes into that result's `state_changes`, whereas the tab is only added to its `tabs` inventory, with no `tab_opened` entry. The delay exists because a result marked `is_error: true` carries neither `browser_state` nor `state_changes`.